Picture a support bot whose Claude API calls all succeed, yet some customers get blank or cut-off replies and nothing is retried. Declined requests can produce that pattern, since they return the same 200 status as answered ones and slip past error handling and automatic retry logic. The signal sits in the response body. Before touching `content`, the bot's code has to look for a `stop_reason` of `"refusal"`, the value marking a request that a safety classifier declined.